A general counsel preparing a board update asks a colleague why the team's AI register does not simply generate each system's legal duties automatically. It would save time, he says.

The ai-governance-legal `/ai-inventory` skill (GitHub repository anthropics/claude-for-legal) explains that leaving out auto-derived obligations is deliberate, and gives three reasons. First, mapping systems to articles is complex, and the EU AI Act is phasing in through 2027. Second, in the skill's words, "Confident-and-wrong on a compliance obligation ends up in a board memo." Third, the inventory is a registry for the lawyer, and the lawyer owns the obligation analysis.

The inventory keeps role, tier and their bases. Obligations are worked through with Claude in conversation, tagged `[verify]`, with `/ai-governance-legal:aia-generation` available for a formal impact assessment.